Preserved thinking, the Claude Platform feature that governs whether a model can use thinking blocks sent back from earlier turns, has stable status. It is supported on nine models: `claude-fable-5-2`, `claude-mythos-5-2`, `claude-fable-5-1`, `claude-mythos-5-1`, `claude-opus-5-6`, `claude-opus-5-5`, `claude-sonnet-5-6`, `claude-sonnet-5-5` and `claude-haiku-5-5`. A developer whose requests name any of these model IDs is working with a stable feature rather than a beta one.